How much detail does a design brief need? A maker of steel water bottles asks this after "cool and premium" gets a default-looking page from Claude Sonnet 5. The model follows explicit specs precisely, so the answer is a concrete spec. One example, a desktop landing page for a supplement brand called AEFRM, fixes each of these:

- **Atmosphere:** cold monochrome, with no bright accent colors.
- **Layout:** clear horizontal sections, a centered max-width container and generous margins.
- **Typography:** a square, angular sans-serif with wider letter spacing than usual.
- **Buttons:** flat and precise, with subtle hover changes.
- **Palette:** a closed list.

```text
Color palette should stay within this range:
#E9ECEC, #C9D2D4, #8C9A9E, #44545B, #11171B.
```

The bottle maker's developer can write a brief under the same headings with the brand's own values, replacing vague adjectives with decisions the model can follow.